Marta manages laptops for a few hundred engineers. Finance has handed her the company's negotiated token rates and asked that every engineer's Claude Code show costs at those rates. She needs one central way to get them onto every machine.

The rates belong in `modelPricing`, a Claude Code setting that makes reported cost figures use contracted prices, and it is delivered as a managed setting. Marta can choose among four delivery routes: server-managed settings, an MDM policy, a `managed-settings.json` file, or a policy helper. Because her team already pushes configuration through MDM, she picks that route. The engineers need Claude Code v2.1.242 or later.

She also adds a step to the contract renewal checklist. The setting holds the terms that were entered into it, so an administrator should update `modelPricing` whenever the organization's contract changes.